**Scope of personal keys and service account keys**

A personal key or service account key, the Claude Console key types that act as you or as a service account, has one of two scopes: a single workspace or the organization. Organization scope reaches further. A key with it works on admin endpoints, and it also works in any workspace where the key's account is a member and can use the API.